**I'm new to this and want to try the Claude Enterprise Spend Limits API from my terminal with cURL before writing real code. What headers go on the request?**

Send two: `x-api-key`, holding your Enterprise Admin API key, and `anthropic-version`, naming the API version. In this example both values come from shell variables you set yourself:

```bash
curl "https://<api-host>/v1/organizations/spend_limits/effective" \
  -H "x-api-key: $ANTHROPIC_API_KEY" \
  -H "anthropic-version: $ANTHROPIC_VERSION"
```

Replace `<api-host>` with the Claude API host. Since this is a `GET` call, the key must carry the `read:spend_limits` scope. Once you move to an SDK or the `ant` CLI, you can stop setting `anthropic-version` by hand, because both add that header to requests automatically.